**Two teams, two models: Claude Opus 4.6 under a Priority Tier commitment, and Claude Sonnet 5. Which one gets a capacity item when moving to Claude Opus 5.6?**

The Claude Opus 4.6 team does. Anyone who holds a Priority Tier commitment and is leaving Claude Opus 4.8, Claude Opus 4.7, Claude Opus 4.6, Claude Opus 4.5 or Claude Opus 4.1 needs a capacity plan for Claude Opus 5.6 that leaves Priority Tier out. The migration checklist doesn't give that item to Claude Opus 5.5, Claude Opus 5 or any Sonnet starting model, so it isn't on the Claude Sonnet 5 team's list. Both teams should still shift heavy Claude API traffic gradually, since that step covers every starting model.